Claude Haiku 5.5 sits at the low end of current Claude base prices, starting from $0.10 for input and $0.50 for output per million tokens. Above it are Claude Sonnet 5.6 at $2 / $10, Claude Opus 5.6 at $4 / $20, and Claude Fable 5.2 at $8 / $40. Each of the four has a 1M-token context and a 128K max output on the synchronous Messages API, matching the legacy Claude Sonnet 5.